Anthropic Interviewer, the Claude-powered research survey tool that conducts user research interviews, runs on three Claude plans: Free, Pro and Max. Anthropic's commercial products are outside its reach for now. It is not currently available for products such as Claude for Work and the Anthropic API.